**Multiagent coordination: where it fits**

Multiagent coordination in Claude Managed Agents (beta) is best suited to complex tasks that span a variety of surfaces or consist of multiple well-scoped tasks serving one goal. Three patterns work well. Parallelization fans out independent subtasks at once and has the agent synthesize the results. Specialization routes work to agents with domain-focused system prompts and tools instead of loading one agent with every capability. Escalation consults a more capable agent or model for some complex subtasks; to consult a model, give the session an advisor (not available on Amazon Bedrock).